**Q: Beginner question, sorry! I keep running into `managed-agents-2026-04-01` described as a "beta header." What is a beta header actually for?**

On Claude Platform, beta headers let you access experimental features and new model capabilities before they become part of the standard API.

The value you've seen, `managed-agents-2026-04-01`, is the beta header for Managed Agents. Web domain restrictions show how it works in practice. That feature uses `allowed_domains` and `blocked_domains` lists to control which sites the `web_search` and `web_fetch` tools can reach. Through Managed Agents its status is Beta, and the header is required. Through the Messages API its status is Available, and no beta header is listed as required for it.